**Q: Is a lowball cost guess harmless when deciding which Claude model/effort cells to test? Worst case I just test a bit more, right?**

Testing more is the harm. The tier × effort walk runs only cells projected under c*, the cost of the incumbent (the cheapest cell that passed your quality floor). Optimistic projections under-prune, so you pay for eval runs on cells that should have been set aside.

Never project from priors alone: early projections in one measured program ran about 2× optimistic. Build each estimate from measurements instead, by multiplying the tier's token prices by a measured token profile that matches the candidate's effort level.